Whether to start from the employer's own job description or offer letter template, or to build from scratch, is the single thing Claude asks about before drafting a sample hiring packet for a Senior Product Manager. It first reads the extracted details back to the user for confirmation, then puts that one question and no others. This exchange appears in the worked example that Anthropic supplies with job-post-builder, a skill in its Small Business plugin.